The two-person team behind a bird-identification chat app wants a cheaper Claude API bill, but their code takes the reply text and throws away the rest of each response. One of them proposes postponing the cost review until a month of token data has piled up.

No delay is necessary. Without per-request `response.usage` logs, the analysis proceeds on an estimate from the request-building code: the size of the system prompt and tool schemas, how deep the loop runs, what `max_tokens` is set to, and whether `cache_control` breakpoints exist. Adding the logging goes on the change list as a free win, meaning a change that does not lower output quality. With neither logs nor a reported bill total, they rank levers in relative buckets ("largest / medium / small"). Once the app logs `usage`, a representative day lets them quote each ceiling as a percentage of the current bill.